Each time a developer tries a cheaper setting on a veterinary appointment-notes summarizer, she pastes in whatever notes arrived that day. The results never line up, and she cannot say whether lower effort on the Claude API hurts.

What she needs is a minimal eval, the cheapest thing that can clear a tradeoff lever such as effort, budgets or model choice. Its inputs are a fixed set of about 20-30 real requests, either pulled from production logs or written by hand. The set is frozen, and every configuration runs the identical requests, so results can be compared directly.

That size supports keep-or-revert decisions on individual levers, as long as trials are repeated. It falls short for the final production cutover, where the published bar is around fifty cases and at least five trials per configuration.